**Example of a Claude Tag routine request**

A routine is recurring work that Claude Tag runs on a schedule, set up with one message. This request creates a weekday check:

```
@Claude every weekday at 9am, compare the onboarding tracker with what was said in this channel yesterday, and post only what needs attention: anything overdue, and anything the thread says has slipped that the tracker still shows on time. Name the owner, link the message, and suggest a next step. If nothing needs attention, post nothing.
```

It covers timing, what to read, what to look for, post contents and quiet days.